A DevOps engineer is scripting Claude Code onto a build machine that runs on Amazon EC2, with Amazon Bedrock as the model provider. Her draft script copies an access key onto the instance, and she dislikes having one more secret to look after when the instance already has an identity in AWS.

She can remove that part. Claude Code on Amazon Bedrock uses the default AWS SDK credential chain, the standard lookup through which AWS SDKs find credentials. When the machine already supplies credentials to that chain, the manual setup step of configuring AWS credentials can be skipped. An Amazon EC2 instance profile is one such supplier, and Amazon ECS task credentials are another, so the same shortcut applies if she later moves the job into an ECS task. The other prerequisites remain: appropriate IAM permissions and the once-per-account use case form for Anthropic models.